**Q: How does Descript use Claude for data requests, and what's left for its data team to do?**

Descript, an AI-powered video editing platform, has made Claude Tag the first line of support for data requests and initial analyses, according to Anthropic's November 2026 Claude Tag guide for startups. People in product, growth, RevOps and finance post questions in Slack and get answers grounded in Descript's dbt models. The data team has shifted its attention. It tracks the artifacts Claude generates to learn which data assets matter most across teams, and it spends its own time on strategic questions and on building the context that makes self-serve work.